Claude Platform is the name of a built-in Claude Code plugin that was added in version 2.1.349 on December 16, 2026. Its job is to search the Claude API docs as you build. The release made it available on the Pro, Max and Ultra plans, in interactive terminal sessions. Anyone who did not want it could turn it off in `/plugin`.